A vendor of recruiting software reaches Claude through whichever provider each client prefers. Its interview-practice chats run long, and an engineer wants to stop resending the whole history, provided the approach works on the routes those clients use.

The fit is message threads, a Messages API beta announced on November 2, 2026 and enabled with the `message-threads-2026-08-12` beta header. The conversation was kept on the server and later requests carried only new messages. Four platforms were listed:

- Claude in Microsoft Foundry
- Claude Models on Google Cloud (Anthropic managed)
- Claude Platform on AWS
- the Claude API

Names matter here. Amazon Bedrock and Claude Models on Google Cloud (Google managed) did not appear in that list, so clients on those routes would keep the existing code that sends full history. A thread also expired 5 minutes after its last request.